**A 20 percent lower token rate**

Two million input tokens plus half a million output tokens come to $45 USD on Claude Fable 5.1, which charges $10 USD per million for input and $50 USD per million for output. The same token counts total $36 USD at rates of $8 USD and $40 USD per million, 20 percent less for input and output alike. Those lower rates are the prices of its successor, Claude Fable 5.2.